**Q: Where do I get the `claude-api` skill? Do I need Claude Code for it?**

Claude Code is one of two ways to get it. The `claude-api` skill, which gives Claude current reference material for the Messages API and Claude Managed Agents (beta), comes bundled with Claude Code, so Claude Code users have nothing to install.

For other setups, the skill is published in the open-source Anthropic skills repository at github.com/anthropics/skills. From there you can install it in any environment that supports Agent Skills. One way is the `npx` command:

```bash
npx skills add https://github.com/anthropics/skills --skill claude-api
```